`MODEL` is the Python variable that selects the Claude model in the Claude Cookbook memory notebook published May 22, 2025. Its default value is `"claude-sonnet-4-6"`, the alias for Claude Sonnet 4.6, and the alias form is used so that the notebook gets automatic updates. When the `ANTHROPIC_MODEL` environment variable is set, its value replaces that default.

```python
import os

MODEL = "claude-sonnet-4-6"
if os.getenv("ANTHROPIC_MODEL"):
    MODEL = os.getenv("ANTHROPIC_MODEL")
```